**Booking travel through Claude in 15 languages**

Fifteen is the number of languages supported by a Claude marketplace plugin for comparing and booking flights and hotels. Phrases such as "vuelos baratos" and "vols pas chers" appear in its listing as examples, next to "tanie loty" and "günstige Flüge". The plugin making this claim is LetsFG, listed as "Book the best flights or hotels".